A `PostToolUse` hook that parses the `WebFetch` result in Claude Code can receive two kinds of content. When the built-in `web-fetch` subagent makes the call, the result is the page text. When Claude calls WebFetch itself, the result is an answer to Claude's question about the page. The hook should handle both page text and answers.